Trying to turn thinking off the Claude Sonnet 5.5 way leads to a rejected request on Claude Sonnet 5.6. The Claude API answers with status 400, and the first sentence of the message reads `"thinking.type.between_tools" is not supported for this model.` That wording points directly at the field to remove. The request still carries `thinking: {"type": "between_tools"}`, the setting that disables thinking on Claude Sonnet 5.5 and that Claude Sonnet 5.6 doesn't support.